# Choosing where a Claude Tag triage runbook lives

A runbook is a team's own document of settled answers. It helps when a Slack intake channel sees the same questions repeatedly, because Claude Tag can use the team's answers instead of deriving one from the channel's history each time. It can state which requests have a standard answer, which go to an owner, and which the team answers itself. Three homes are available.

**Choose the Channel instructions field if the runbook is short.** The **Channel instructions** field is on the channel's Configure page. It needs no connection, a short runbook fits in it whole, and the instruction reaches every new session in the channel.

**Choose a document if the team already maintains one,** such as a Google Doc. Two conditions apply: an admin must have connected the app that holds the document, and the account behind that connection must be able to see it. **Channel instructions** then point Claude at the document, and the team goes on editing it in its usual place.

**Choose a skills repository if every change should be reviewed as a pull request.** A skills repository is a git repository that an Owner registers and attaches to the channel, and the runbook is kept there as a skill. Merging a pull request syncs the update to the organization automatically. Anyone in the channel can ask Claude to draft the pull request.

Whichever home you pick, make later changes there: save the edited field, edit the document, or merge a pull request. Then test the new answer in a fresh thread, since a thread already underway holds on to the instructions and skills it started with.